**Q: We configure tracing partly through environment variables on our servers and partly in code. How can I tell what my Anthropic Python client actually ended up with?**

Read `client.open_telemetry`. In the anthropic Python SDK, it shows the effective OpenTelemetry settings after the client's constructor arguments and the `ANTHROPIC_OPEN_TELEMETRY*` environment variables have been merged.

```python
import anthropic

client = anthropic.Anthropic()
print(client.open_telemetry)
```

The result reports `propagation`, which covers the `traceparent` header on outgoing requests, and a `traces` group with `enabled`, `content_mode` and `max_content_bytes`. These settings describe the client only. Recording spans also requires `opentelemetry-sdk` and a global tracer provider registered before the call. OpenTelemetry tracing in the SDK is in beta.